**Q: Our engineering ladder has its own levels and competencies. Won't an AI-written review just use some standard industry ladder?**

Give Claude Cowork your organization's own review framework, and every performance review draft maps to your levels and your competencies instead of a generic ladder. To do that, put the framework file, for example `eng-career-framework.pdf`, in the working folder you point Cowork at, and ask it to "draft the review in our framework." Cowork reads the framework from that folder when it writes each report's draft. If you create a Cowork project from the folder, the framework stays attached along with your writing voice.